The knowledge-wiki quickstart's "Run the build" cell, in anthropics/claude-quickstarts, archives its Claude Managed Agents session during cleanup after a kernel interruption. If the cell prints that a session was not archived, the user should archive that session by hand. An open run keeps spending until it reaches the budget. The build session carries the notebook's `BUDGET_USD` value as a cap, and the platform stops new work there, to within one model request per working agent.